**Q: I built a little report of which features each role can use, by looking for rows like `chat`. One role shows almost nothing, yet its members clearly use those features. Why?**

Look for a blanket row on that role. The Claude API's List RBAC Role Permissions endpoint (beta, Claude Enterprise organizations only) can return `capability_access_all` or `capability_access_all_ga` as the `action` on an `organization` resource. If your code only counts per-feature rows, it under-reports the role's effective access. Treat a blanket row as granting each product-feature entitlement it covers. For `capability_access_all`, that means all of them except `inference_hooks_inspection`, which requires its own row. For `capability_access_all_ga`, it means the stable-feature subset of those at permission-check time. Don't expand either one into model-access entitlements, since neither grants them.